**Q: I exported `ANTHROPIC_LOG` in my shell, but my Node app's Anthropic logs didn't change. Also, can I parse those lines for metrics?**

Check how the client is constructed. The Anthropic TypeScript SDK takes its log level from either the `ANTHROPIC_LOG` environment variable or the `logLevel` client option, and the option wins when it's set:

```typescript
const client = new Anthropic({
  logLevel: "debug" // overrides ANTHROPIC_LOG
});
```

If your code passes `logLevel`, remove it so that the environment variable takes effect, or change the value in code.

As for metrics, don't build on the log text. The SDK's log messages are intended for debugging only, and both their format and their content may change between releases, so a parser could break after an upgrade.